**Where `user_profile.program_status_updated` appears in its own payload**

The string `user_profile.program_status_updated` names the Claude Platform webhook event for possible changes in a customer's Enterprise Frontier Safeguards (EFS) status. In the payload it sits at `data.type`. The top-level `type` holds only the generic value `"event"`.

```json
{
  "type": "event",
  "id": "whe_8c1d3e7a2f9b4d6e0a5c7f1b3d9e2a4c",
  "created_at": "2026-11-20T17:02:41Z",
  "data": {
    "type": "user_profile.program_status_updated",
    "user_profile_id": "uprof_011CZkZCu8hGbp5mYRQgUmz9",
    "id": "uprof_011CZkZCu8hGbp5mYRQgUmz9",
    "organization_id": "org_011CZkZBj9RsYd3wNcHvKq6t"
  }
}
```

Next to the event name, `data` includes `user_profile_id`, `id`, and `organization_id`. None of the fields gives a status.